A stuck scientist has three ways to invert a problem: release a parameter that had been held fixed, swap an unreachable goal A for a comparable goal B, or start from a result already in hand and ask "I have the answer; what is the question?" These three numbered strategies make up Skill 7, Problem Inversion Strategies, in the scientific-problem-selection skill that ships with Anthropic's Bio-Research plugin.